An unanswered tool call does not stop needing a reply because the client disconnected. When Go code rejoins a Claude Managed Agents session and lists past events with `ListAutoPaging`, it should look for calls that paused for a decision and show neither a confirmation nor a result. Each one gets an allow or deny, decided the way live paused calls are: ask a person or apply your own rule, and deny when unattended. These are the calls with evaluated permission `ask`, and the reply is an `OfUserToolConfirmation` event.